Before a proposal goes to a client, an account director always finds one last flaw, such as a stretched logo or a stray font. She asks what a final review step looks like when it is written into instructions for Claude.

The applying-brand-guidelines example skill in claude-cookbooks, a package of brand instructions that Claude loads for document work, has a "Before Finalizing" list under its quality standards. It has Claude ensure six things. The logo is properly placed and sized. All colors match the brand palette exactly. Fonts are consistent throughout. There are no typos or grammatical errors. Data is accurately presented. A professional tone is maintained.

The first three items concern appearance, and the last three concern the words and figures. Her stretched logo falls under the first check, and her stray font falls under the third.